**Q: If I give a Claude Enterprise MCP tunnel the wrong type of CA, I'll get told right away, correct?**

Not always. The tunnel requires a certificate authority (CA) that is a private, self-signed root, and the two kinds that miss this requirement behave differently.

A publicly trusted root fails visibly, because Anthropic refuses it.

An intermediate CA fails later. The upload completes without an error, so nothing warns you at that point. The problem appears in traffic: when the tunnel has no other CA, each request fails.

Because the second case gives no signal at upload, confirm beforehand that the certificate is self-signed and private. Neither an intermediate nor a public root meets the type requirement.